# Pairing session: can users edit Claude's reasoning before a follow-up?

Two developers discuss a tutoring app built on the Claude Messages API. The app displays the `thinking` blocks that Claude returns when it reasons before answering.

**Ines:** Product wants an edit button on the reasoning, so a student can fix a wrong step and resubmit.

**Tomasz:** What the student reads isn't the reasoning itself. We set the thinking `display` value to `"summarized"`, so a separate model condenses the thinking into its key ideas. The model that did the thinking is never given that summary.

**Ines:** Then how does the reasoning carry over to the next request?

**Tomasz:** Through `signature`, the field that holds the full thinking in encrypted form. The API reads it to check that Claude authored the block and to restore the reasoning. It's opaque, so we can't parse it, and we shouldn't count on its length.

**Ines:** Suppose I send the edited block anyway.

**Tomasz:** Editing a run of thinking blocks gets a 400 error. So does reordering the run or dropping part of it.

**Ines:** What if we switch to `display: "omitted"` and type into the empty `thinking` string?

**Tomasz:** The signature comes out identical under every `display` value, and the API ignores any text added to an empty block. Also, don't confuse that empty block with `redacted_thinking`, a separate type that can appear when reasoning is redacted for safety.

**Ines:** Could we discard the bad reasoning instead?

**Tomasz:** For earlier turns, yes, provided we're outside a tool loop and the block isn't sandwiched between two that we keep.

**Ines:** And hiding the text saves no output tokens?

**Tomasz:** Output tokens count the full thinking, not the summary, so the displayed length isn't what gets counted.